**First step for "unexpected tool_use_id"**

*``unexpected `tool_use_id` found in `tool_result` blocks``. Claude Messages API, async tools. Where do I start?*

Take the rejected result's `tool_use_id` and search the request's `messages` for a `tool_use` block whose `id` matches it.

A match means the call's first result was final. The call was therefore never async, and the rejected block is a second result for it. Drop that late result. Check the first result for a missing `status`, because a result without one is final even if its `content` says the work only started. For future calls that need several results, answer first with `status: "running"`.

No match points elsewhere: a wrong ID, a call held by a message thread, or messages that are gone.